**What is `MessageContentAggregator` actually for?**

*I keep seeing this class in Claude C# streaming code and can't tell what problem it solves. Can someone explain it like I started last week? Because I did.*

It lets one request give you both live output and the complete reply. In the Claude API C# SDK, going over a stream a second time sends another request, so you can't print the events in one pass and fetch the whole `Message` in another. `MessageContentAggregator` gathers the events while your `await foreach` loop reads them. You attach it by passing it to `.CollectAsync(aggregator)` on the stream:

```csharp
var aggregator = new MessageContentAggregator();
await foreach (RawMessageStreamEvent streamEvent in client.Messages.CreateStreaming(parameters).CollectAsync(aggregator))
{
    if (streamEvent.TryPickContentBlockDelta(out var delta) &&
        delta.Delta.TryPickText(out var text))
    {
        Console.Write(text.Text);
    }
}
Message message = aggregator.Message();
```

For `client.Beta.Messages`, the counterpart is `BetaMessageContentAggregator`.